You sent an inference request on behalf of an end customer on Claude Platform, it carried their user profile's ID, and Anthropic refused it. If you decide to ask Anthropic about it, identify both the call and the customer. That means including the refused request's request ID and the user profile's ID, which starts with `uprof_`.